**Start, send, read: the operations of a removed Agent SDK interface**

Starting or continuing a conversation, sending a message and getting the reply were the operations that one TypeScript Agent SDK interface was reduced to. A new conversation came from `createSession()` and an existing one from `resumeSession()`. The message went out through `session.send()`, and the reply arrived through `session.stream()`. This was the V2 session API, last included in 0.2.x and gone as of 0.3.142.